Where does an edit go when no API request can make it? For Claude's access in Slack, the answer is claude.ai. Claude Tag groups access into Bundles, named sets that can hold connectors, repositories, plugins, credentials, and domains, and some of them change only in claude.ai. These are known as Bundles that the API can't change, and their contents lie outside the reach of the Claude Tag API, a beta that only Claude Enterprise organizations can use.